"A policy that tries to cover everything covers nothing." That reasoning explains why, in Anthropic's claude-for-legal repository, the user rather than Claude chooses the sections of a draft AI usage policy. Before drafting begins, Claude is directed to ask about the needed sections, the intended audience and the deployment context. The skill that builds in this scope interview is policy-starter, found in the ai-governance-legal plugin.